**Q: Claude Code told me `this gh is too old for a watch` after I ran `/ship` on my GitHub repo. What is a watch, and what does it need?**

A watch is the follow-up work that Claude keeps doing on your pull request. It begins once `/ship` finishes its review, or when you type `/steward`. For a GitHub pull request, the watch relies on three things: the GitHub CLI (`gh`), which has to be both installed and signed in, along with `git commit` and `git push`. The message you saw means that your `gh` version is below the minimum. Upgrade the GitHub CLI to version 2.63 or newer, then type `/steward` in Claude Code to get the watch going.